How long until there is something real to show users? A landscape architect with a product idea asks this before committing her evenings to it, expecting the answer to be half a year. Anthropic's "The founder's playbook: Building an AI-native startup" makes a shorter claim. With agentic coding, where a founder describes the product in plain language and directs AI to write, test and debug the code, the playbook says the timeline from "I have an idea" to "I have a product" is now measured in days, not months. It also describes a change in the division of labor. The founder's role now centers on what to build and why, while AI handles the actual construction of real infrastructure that is ready for real users. Her own work, on that account, is choosing the product and its purpose.